**How the Commercial Counsel practice profile learns**

The practice profile of the Commercial Counsel plugin in Anthropic's claude-for-legal repository is the `CLAUDE.md` file describing the team, and the README says that it isn't static and improves as the plugin is used. Skills tell the user when an output relied on a default that should be tuned. The `playbook-monitor` agent proposes updates when the team's practice diverges from its playbook. Users have three direct options as well: re-run setup, edit the file directly, or tell a skill to record a new position.